The minimum set of scopes for the user flow is what a Zoom integration should request, and the exact workflow should be confirmed before any wide request is made. Asking for broad Zoom OAuth scopes too early is flagged as a frequent error. Both the warning and the instruction to identify minimum scopes are found in `/setup-zoom-oauth`, a skill of the Zoom plugin in the anthropics/knowledge-work-plugins repository.